A game studio's agent triages bug reports overnight. Some mornings the developer finds that it stopped hours earlier, nobody was told, and months of old runs are still lying around.

Claude Managed Agents (beta) addresses both problems with webhooks and session deletion. The recommended monitoring is an alert in three cases: a session goes idle, reaches its budget (the spending cap set with `budget`), or terminates. When a session goes idle, he should also check why it did.

For retention, the advice has two parts. Store the events that you want to keep in your own logs, and delete the sessions that you no longer need. Deletion matters because sessions are stateful resources whose transcripts persist until you delete them.